Anthropic's SWE-bench Pro model comparison draws on different numbers of runs for different Claude models, counted over 478 coding problems:

- Claude Fable 5.1, default effort: one run, August 26, 2026, with 92.3% solved at $1.19 USD per solved task.
- Claude Opus 5.5 at `low`, `medium` and `high`: two runs pooled for each setting.
- Claude Sonnet 5.5 at `medium` and `high`: two runs pooled for each setting.

The 478 problems come from Anthropic's own subset, whose scores are not comparable to the public leaderboard.